Reaching Claude through a cloud platform from Rust starts with picking the right Cargo feature of the beta `anthropic` crate. Amazon Bedrock needs `bedrock`, which covers both `bedrock-mantle` and `bedrock-runtime`. Claude Platform on AWS needs `aws`. On Google Cloud, the Google managed offering of Claude Models uses `vertex` and the Anthropic managed offering uses `google-cloud`. Microsoft Foundry uses `foundry`. For instance, a Foundry project runs `cargo add anthropic --features foundry` and then imports the `foundry` module from `anthropic::platforms`.